A product director outside the rotation wants a weekly glance at how each service fared, without the detail meant for the incoming engineer. The `oncall-handoff` template in Anthropic's claude-tag-oncall plugin includes a compact variant, the weekly digest, for a broad audience. It fits in one screen and is grouped by service, not by category. The header counts pages, high-urgency pages, incidents and open items, each service gets one line, and a closing line gives carried-forward and resolved counts with a link to the full report:

```
Oncall week <start>–<end> <tz> — <N> pages (<H> high), <I> incidents, <O> items open.
- search-svc — quiet.
Carried forward: <n> items, <r> resolved this week. Full report: <link>.
```

A busier service's line summarizes its incidents, pages and open work.